**Knowing what each prompt change did and what it cost**

Suppose an agent on Claude Fable 5.2 both goes quiet during long turns and asks for approvals it doesn't need. Apply the fix for the silence first, and measure on your own tasks how the behavior changed and how many tokens the change cost. Then do the same for the approvals. This practice of applying a single fix per observed behavior and measuring it is the fourth and final step when migrating to Claude Fable 5.2.